**If I press `←` to send my Claude Code session to the background, what happens to stuff I queued? Sometimes I get "Cannot open agents" instead.**

Queued messages travel with the session, and Claude reads them in the background in the order you sent them.

Some entries can't make the move: commands, `!` shell commands, and certain messages, for instance one that has an IDE selection attached. Pressing `←` while any of these is in the queue leaves the session in the foreground and shows the notice starting with `Cannot open agents`. Once that entry is out of the queue, press `←` again to background the session.